Reviewing a pull request for an events company, Amara sees code that creates join passes for Zoom video sessions. She wants to check where the signing credentials come from and whether anything sensitive travels back to the phone in the reply.

Two of the required backend assertions in the Video SDK Token Contract Test Spec, a reference in the partner-built Zoom plugin, give her the checklist. Signing must use `ZOOM_VIDEO_SDK_KEY` together with `ZOOM_VIDEO_SDK_SECRET`, and both must come from server config. The token response must also not expose secret material. Amara can confirm that the signing code reads those two values from the server's configuration, then request a token and inspect the response. The contract's required outputs are `token`, `expiresAt` and `sessionName`, and no secret should appear anywhere in what is returned.